**What `CLAUDE_CODE_DISABLE_MOUNTED_DRIVE_RM_PROMPT=1` covers**

`CLAUDE_CODE_DISABLE_MOUNTED_DRIVE_RM_PROMPT=1`, set in the shell that starts Claude Code, ends the mounted drive prompt for that session. This is the prompt that macOS, Linux, and WSL users get when a recursive `rm` targets a mounted drive path. It stops for an entire drive such as `/Volumes/USB`, and also for the other mounted drive path shapes that Claude Code checks, such as `/Volumes/USB/build` or `/mnt/c/Users`. As an example, with the allow rule `Bash(rm *)`, Manual permission mode, and `/Volumes/USB` as the working directory, `rm -rf build` runs without asking.